**Q: Claude just built our new campaign dashboard and I love the layout, but now the reviews from earlier years look completely different. Do I have to rebuild them by hand?**

No. Attach the older performance reports and ask Claude to reformat them to match the new structure. Claude preserves the original data and insights while it restructures everything, so your dashboards end up consistent with each other. A prompt along these lines works as a follow-up in the same conversation:

```
I'm attaching performance reviews from years prior. Reformat these older reports to match the new structure—keep all the original data and insights, just reorganize into the current template format.
```